**How to Get Minutes Conversation Memory Running**

Minutes Conversation Memory, a Claude marketplace plugin for recording and recalling conversations, runs entirely on the user's computer, so it depends on a locally installed program called the Minutes engine.

**Step 1: Let the extension fetch the engine.** Normally the extension downloads the engine the first time it runs.

**Step 2: Install by hand if that is not possible.** Manual installation applies when the machine cannot reach the internet or when no binary is published for the platform. Both routes start at https://useminutes.app:

- On macOS and Windows, get the free desktop app. It includes the engine and keeps it updated.
- On Linux, install the CLI from the same page.

**Step 3: Recognize a missing engine.** Without the engine, the extension still starts and still lists its tools, so a visible tool list does not prove that the engine is present. Each tool reports what is missing.

**Step 4: Know which transcriber is in use.** Speech is transcribed on-device with sealed local whisper.cpp. A retained preference for Parakeet or Apple Speech resolves to Whisper until those helpers support secure byte transport. On-device summarization is optional and uses Apple Foundation Models on macOS 26+.

**Step 5: Capture something.** The listed capture tools include `start_recording`, `stop_recording`, `start_dictation`, `stop_dictation`, `start_live_transcript`, `process_audio`, `add_note`, `get_status` and `list_processing_jobs`. Dictation uses the same local engine and types straight at the cursor. A live session is promoted into a summarized meeting when the user stops it, and that meeting is diarized, meaning its speech is labeled by speaker.